**What do I gain by letting the lead run in parallel with its subagents?**

*Before I rework my Claude Fable 5.1 coding harness: does this just trade speed for worse results or a bigger bill?*

You gain time, without that tradeoff. On coding tasks, when a Claude Fable 5.1 lead agent (the one delegating work) is allowed to continue while its subagents are busy, the average time to completion falls. Output quality, the number of tokens used, and cost all come out about the same as with a lead that stops for each subagent. The improvement is an average across runs, and the finding is stated for coding tasks specifically.